**Who must be told: a decision guide from the clinical-trial-protocol skill**

Three events in a trial set off reporting duties in the guidance of clinical-trial-protocol, a skill in Anthropic's anthropics/healthcare repository. The institutional review board (IRB) figures in all three.

**If the protocol is amended with new risks,** re-consent is required. Submit the amended informed consent form (ICF) to the IRB, and have both currently enrolled and new participants sign the updated form. The skill's documentation rule for consent is that the participant, or a legally authorized representative (LAR), and the person obtaining consent each sign and date the form. Study records hold the original, the participant keeps a copy, and the medical record documents the consent.

**If the study terminates early,** five notifications follow under Section 10.2:
- The IRB hears immediately and is given the reason.
- FDA is notified within the regulatory timeframe, for IND (drug) and IDE (device) studies.
- Every enrolled participant is sent a letter.
- All investigator sites are informed.
- ClinicalTrials.gov is updated to the status "Terminated", with the reason.

**If confidentiality is breached,** report it to the sponsor and the IRB, and to participants if they are identifiable. Put mitigation measures in place. The outside authority depends on the regime: the Office for Civil Rights (OCR) for HIPAA, and the supervisory authority for the General Data Protection Regulation (GDPR).

Protocols from this skill are preliminary and do not replace legal review.